# Briefing: outcomes that a tool-using Claude Messages API integration must handle

**Stop reasons.** The Claude Messages API enumerates eight values in its `StopReason` type:

- `"end_turn"`
- `"max_tokens"`
- `"stop_sequence"`
- `"tool_use"`
- `"pause_turn"`
- `"refusal"`
- `"model_context_window_exceeded"`
- `"schema_enforcement_failed"`

**Text editor errors.** A separate enumeration, `TextEditorCodeExecutionToolResultErrorCode`, holds the error codes for text editor code execution tool results. It contains five values: `"invalid_tool_input"`, `"unavailable"`, `"too_many_requests"`, `"execution_time_exceeded"` and `"file_not_found"`.

**Calls that are still running.** The wait tool, `WaitTool20261101`, is what the model calls when nothing remains for it to do until a running tool call has a result. Despite the name, the API does no waiting. The developer decides when the next request goes out, and any of three events is the signal to send it:

- A result is ready.
- Any `timeout_seconds` in the input of the `wait` call has passed.
- The developer's `max_wait_seconds` has passed.

That follow-up request has two duties. The `wait` call gets its own `tool_result`. Each result that is ready also travels as a `tool_result`, labeled with the `tool_use_id` of the call that it belongs to. If two running calls have finished by then, for instance, the request carries three `tool_result` entries: one answering the `wait` call and one for each finished call.